**Why a colleague's Claude plugin may update or switch off**

A plugin you received from a teammate can change when its author edits it. If you have it turned on, the new version reaches you everywhere you use Claude, and that includes chat on the web. You may also find the plugin turned off after an update, as can happen when the author adds a hook, and you are able to turn it on again. This is how edits travel for a plugin distributed with **Share** on a Team or Enterprise plan.